**Too many check-ins, or too few, from Claude in Slack**

Two opposite problems share a cause: Claude changes something you wanted to review beforehand, or Claude stops for replies so frequently that it mostly waits. Both can arise when Claude is left to judge each case. Tell Claude Tag which decisions are its own and which return to you:

```text
@Claude update the retry logic the way this thread decided. Handle test failures and lint yourself. Come back to me before changing any public interface, and for anything you're not sure is in scope.
```

This wording guides Claude but enforces nothing. Back a mandatory decision with a control such as branch protection for merges.